**Q: Checking my understanding: with QuickDesign, product, person and room each go in as their own image and the prompt just refers to them by label?**

That's right. In the QuickDesign CLI skill's pattern for UGC (creator-style) video on Seedance 2.0 R2V, a reference-to-video model, each image is passed with its own `--reference-image` flag. The product is labelled `@Image1`, the avatar `@Image2` and the scene `@Image3`. The labels carry the visual detail, so the prose covers only the action and the quoted speech. For settings like a kitchen scene, a bathroom mirror selfie or an office desk POV, the skill (`quickdesign`, in anthropics/claude-plugins-community) has Claude ask whether you have a reference photo of the actual room, and pass it as `@Image3` if you do.